# Design note: keeping Claude Code plugin state across updates

Claude Code gives a plugin two directories with different lifetimes. `${CLAUDE_PLUGIN_ROOT}` is the install directory, and it moves: each version is placed in its own cache directory, so an update changes the path. State does not belong there. `${CLAUDE_PLUGIN_DATA}` resolves to `~/.claude/plugins/data/<id>/` (with `<id>` derived from the plugin identifier), is created on first reference, and survives updates. It is the place for caches, virtual environments, and `node_modules`.

Persistence raises one problem. A new version may ship a different `package.json` while the old `node_modules` remains in the data directory. A plugin that installs its own Node.js dependencies handles this with a `SessionStart` hook of type `command` in `hooks/hooks.json`, running this command (inside the JSON file, the double quotes are escaped as `\"`):

```bash
diff -q "${CLAUDE_PLUGIN_ROOT}/package.json" "${CLAUDE_PLUGIN_DATA}/package.json" >/dev/null 2>&1 || (cd "${CLAUDE_PLUGIN_DATA}" && cp "${CLAUDE_PLUGIN_ROOT}/package.json" . && npm install) || rm -f "${CLAUDE_PLUGIN_DATA}/package.json"
```

The command has three stages:

1. `diff` compares the shipped `package.json` with the copy in the data directory. A match ends the command.
2. A missing or different copy, as on the first run or after an update alters the file, triggers a fresh copy and `npm install` in the data directory.
3. If that stage fails, `rm -f` deletes the copy, so the next comparison fails and the install is attempted again.

With the packages in `~/.claude/plugins/data/<id>/node_modules`, the plugin's MCP server finds them by setting `NODE_PATH` to `${CLAUDE_PLUGIN_DATA}/node_modules` in its `env`.